Two engineers on a mobile team want training at different levels. Lina has never pointed an AI coding tool at the team's repository. Owen already uses Claude Code, but he watches every step because he doesn't trust a long run left unattended.

Claude Academy has a Claude Code course for each. Lina should take "Claude Code 101" (12 lessons, 1 quiz, 1.5 hours), which teaches using Claude Code on your codebase so that tasks that took an afternoon can fit in one session. Owen should take "Claude Code in action" (9 lessons, 1 quiz, 1 hour), which teaches running long, hands-off Claude Code sessions you can trust by steering, configuring, automating and verifying them. Both titles appear on the "All resources" page at academy.claude.com/all, so each engineer can go straight to the matching course.